**New provider block is saved and the credential is in place on self-hosted Claude Managed Agents. Am I done, or does something have to be bounced?**

Two steps remain. With the provider's `inference:` sample in the server's settings file and the credential given to the server, restart your servers, and afterwards check the provider.

On Docker Compose, the right command depends on what the credential step touched. A restart doesn't reread `.env` or `docker-compose.yml`. If you edited either file to supply the credential, skip the plain restart and run this:

```
docker compose up -d
```

When neither file changed, the ordinary restart is the one to use. The provider check comes last in both cases.